**Q: If I archive an idle cloud session that still has background tasks going, Claude Code on the web will warn me first, won't it?**

Usually not anymore. As of the Claude Code 2.1.340 changelog, Claude Code on the web changed how archiving an idle cloud session works: it usually skips the confirmation when background tasks are running. That matters because archiving can stop those tasks. If a background task in the session still needs to finish, check on it before you archive, since a confirmation usually won't appear.